**No idea who our Anthropic contact is, and the Compliance API is stuck on**

*I inherited admin duties last week. I can't switch off the Compliance API, and I don't know whether we even have an account rep. Am I out of options?*

There are two routes, so you don't need a named contact. An organization that can't turn off the Compliance API should ask its Anthropic account team or Anthropic support at https://support.claude.com. One known cause is worth checking first: a Claude Console organization with Enterprise Frontier Safeguards can't disable the Compliance API on its own. Before you make the request, bear in mind that activity and transcripts not captured while the Compliance API is off can't be recovered later.